**How Sentry's hosted MCP server treats `Bearer` tokens**

Sentry's hosted MCP server, according to Anthropic's Sentry triage quickstart, reads the `Bearer` scheme as a token from its own OAuth flow. Such a token is bound to the user who approved it and inherits that user's standing in the org. Organizations that enforce SSO or are otherwise policy-restricted can reject it on every call. The quickstart reports seeing this as 403s on Sentry's own org, and it advises assuming that any SSO org may behave this way until a manual run proves otherwise.